An IT administrator at an architecture firm has been emailing staff a reminder to point Claude only at their own working folder or the shared projects volume. People forget, and sessions end up attached to downloads and old backups. In Claude Desktop on third-party (3P), the administrator can enforce the rule by setting `allowedWorkspaceFolders` in the managed configuration. The setting restricts which paths users may attach as workspace folders, meaning the folders whose files the agent reads, creates, and modifies in a session.

The value is a list of root folders:

```json
["~/Documents/Claude", "/Volumes/Shared/Projects"]
```

With this list in place, users may attach only folders inside one of the two listed roots. A drafter can attach a client folder under `/Volumes/Shared/Projects`, but not `~/Downloads`.